Apprentice welders check a training app on their phones between tasks. Under a one-line answer about gas flow, the supporting excerpt runs for several screens, covering electrode storage and helmet shades too. The developer has been cutting it off after 200 characters, which often hides the relevant sentence.

The excerpt is the `cited_text` of a citation from the Claude Messages API, and its length depends on how the `search_result` block (the citable content sent in the request) was divided. The text block is the smallest citable unit: `claude-opus-5-6` and the other supported models cite whole blocks, not substrings within one. Splitting `content` into small, focused blocks gives finer boundaries:

```json
"content": [
  { "type": "text", "text": "Gas flow: Set the regulator before striking an arc." },
  { "type": "text", "text": "Electrodes: Store rods in a dry container." },
  { "type": "text", "text": "Helmets: Choose the shade by amperage." }
]
```

A citation of the first block alone returns just the gas flow line.